A partnerships director at a legal technology company wants to know where an integration with Anthropic's legal plugins would fill a stated gap. CONNECTORS.md in the anthropics/claude-for-legal repository keeps a wanted list of connectors, MCP servers linking Claude to outside systems, that would make specific Claude for Legal plugins significantly more useful. Its entries include:

- Thomson Reuters (CoCounsel, Practical Law, Westlaw), for research and drafting in every plugin
- SS&C Intralinks / Datasite, for VDR (virtual data room) access in `corporate-legal` diligence
- Relativity / Everlaw beyond read access, for eDiscovery workflow in `litigation-legal`
- State bar CLE (continuing legal education) trackers, for `law-student` bar prep
- Court e-filing systems (PACER write, state e-filing), which would need a hard irreversibility gate

Anyone who builds or operates one of these is pointed to the file's submission steps, which include a pull request to the plugin's `.mcp.json`.